Priya maintains a travel-booking backend, and her Claude tool definitions are scattered across a dozen files in slightly different shapes. She wants one tidy catalog before she adds a lookup layer on top. The Claude Cookbook recipe "Tool search with embeddings" (published November 24, 2025) gives her a template in Python: `TOOL_LIBRARY`, a plain list of 8 tool definitions covering two domains, Weather and Finance. Every entry carries a `name`, a `description` and an `input_schema` of type `"object"`, which holds `properties` and a `required` list.

```python
TOOL_LIBRARY = [
    {
        "name": "get_timezone",
        "description": "Get the current timezone and time for a location",
        "input_schema": {
            "type": "object",
            "properties": {
                "location": {
                    "type": "string",
                    "description": "City name or timezone identifier",
                }
            },
            "required": ["location"],
        },
    },
    # ...seven more tools
]
```

The recipe uses eight tools only for demonstration clarity; the same approach scales to hundreds or thousands.